A developer who has never changed an app's signing algorithm in the Claude Console should expect its ID tokens from Sign in with Claude (beta) to arrive signed with ES256. RS256 signatures appear only once the app has been switched to RS256 in the Console. Without that switch, Anthropic stays with its default, ES256.